Leftover TODO comments and debug code should be gone from a Claude Code slash command before marketplace release, its performance should be acceptable, its security reviewed and its privacy considered. Users should also get a complete README, a troubleshooting guide, a support contact, a way to send feedback and a stated license. These ten checks are grouped under Quality and Support respectively in the pre-release checklist that the plugin-dev plugin's command-development skill includes in its marketplace-considerations reference, within Anthropic's claude-plugins-official repository.